Version 0.2.0 of ClaudeForFoundationModels (anthropics/ClaudeForFoundationModels) added two Fable models when it shipped on 2026-09-09: `claude-fable-5` and `claude-fable-5-1`. This release also carried a breaking change, since it adopted Xcode 27 beta 5 and started replaying assistant turns, Claude's earlier replies, as the API sent them.